A policy author on Claude Platform on AWS who allows `aws-external-anthropic:Create*` and expects it to cover every addition will miss some `POST` routes. Attaching a workspace to a telemetry destination at `/v1/organizations/telemetry_destinations/{id}/workspaces/{workspace_id}` takes `AddTelemetryDestinationWorkspace`, an action limited to destinations with the **Workspaces** option set to **Selected**. Posting a new skill version to `/v1/skills/{id}/versions` takes `UpdateSkill`. Adding an external key at `/v1/organizations/external_keys` takes the AWS IAM action `RegisterKey`.